**Three permission policy attributes for the `bash` tool**

To see which permission policy governs execution of the `bash` tool on a Managed Agents agent on Amazon Bedrock, look for three nested attributes: `always_allow`, `always_ask` and `auto`. The schema documentation gives each a heading but shows no fields inside it. All three are read-only members of `tools.agent_toolset_20260401.configs.bash.permission_policy`, in the `anthropic_beta_bedrock_agent` data source of the Anthropic Terraform provider, a public beta.

```
permission_policy (Attributes): always_allow, always_ask, auto
```